# How to create and update an agent with `ant apply`

`ant apply` is a command of the `ant` CLI that turns files in your repository into Claude API resources and keeps them updated. It handles agents, environments, skills, memory stores, deployments, and vaults, and it needs CLI version 1.30.0 or later. Because the definitions are files, they go through the same review as your code.

**1. Describe the agent.** Save this as `agents/summarizer.md`:

```markdown
---
name: Summarizer
model: claude-opus-5-6
---

You are a helpful assistant that writes concise summaries.
```

The frontmatter is the agent's configuration, and the text beneath it is the system prompt. You don't declare a resource type here: `ant apply` infers that the file is an agent because it sits in `agents/`.

**2. Run the command** from the repository root:

```bash
ant apply agents/summarizer.md
```

**3. Read and approve the plan.** In an interactive terminal, the CLI lists the credentials, host, organization, and workspace it will use, followed by the action planned for each file. It then waits at this prompt:

```text
Apply these changes? (y)es / (n)o / (d)etails
```

Type `d` to inspect the fields of the new agent before you decide, or `y` to go ahead.

**4. Commit `claude-lock.json`.** The command writes this lockfile to record which resource each file created. With the lockfile committed next to the agent file, later runs on your machine or in CI find the existing agent and don't create a second one. The agent's ID, which you need to start a session, is also listed there.

**5. Make changes by editing.** Revise the prompt or frontmatter and run `ant apply` again. The plan now shows an update in place of a create, and `d` displays a field-by-field diff.